**Trading isolation strength for compatibility**

Olga, a DevOps engineer, moves her team's agent into an environment that is already isolated by another layer. The agent confines its own shell commands as well, and she wants to know whether there is a compatibility option for this layered arrangement before she gives up on confinement.

The TypeScript Agent SDK offers the `enableWeakerNestedSandbox` field in `SandboxSettings`, the object passed as the `sandbox` option of `query()`. It is a boolean that enables a weaker nested sandbox for compatibility. The default is `false`, so the weaker mode applies only if Olga asks for it:

```typescript
options: {
  sandbox: { enabled: true, enableWeakerNestedSandbox: true }
}
```

The resulting sandbox is weaker than the standard one. The field is separate from `failIfUnavailable: false`, which falls back to unsandboxed execution when the sandbox fails its startup check.